**Q: If a product was sold out for part of the month, I assume the inventory planner still divides sales by the full 28 days. Correct?**

That is not how it works. The inventory-planner skill in Anthropic's small-business plugin excludes stockout days from the denominator, so velocity, the daily sales rate, becomes units sold ÷ days the item was actually available. Its reasoning is that days with zero stock are not days of zero demand.

Dividing by the full window would understate the rate for anything that sat empty. The skill warns that skipping this step permanently under-orders exactly the items that keep running out, which is why it lists stockout periods among the distortions to strip out of the velocity figures.